# Schema review: a vector column declared at 2048 dimensions

A brokerage's research portal, which uses Claude to write answers, stores text embeddings from Voyage AI by MongoDB. The embedding dimension is the count of numbers in each vector, and the proposed database schema fixes the column at 2048. The reviewer checked every model on the team's shortlist against that width.

**`voyage-4-nano`: matches by default.** Its default dimension is 2048, whereas the other latest-generation Voyage AI text models default to 1024. Note how it is deployed. It is an open-weight model under the Apache 2.0 license that the team would download from Hugging Face (`voyageai/voyage-4-nano`) and run itself. The Atlas Embedding and Reranking API does not serve it.

**`voyage-4-large`: supports 2048, defaults to 1024.** This model has the best general-purpose and multilingual retrieval quality. Like its predecessor `voyage-3-large`, it has a 32,000-token context length and also offers 256 and 512 dimensions.

**`voyage-finance-2`: cannot match.** It is optimized for finance retrieval and retrieval-augmented generation (RAG), which suits the content, but 1024 is its only dimension. It belongs to the previous generation and has a 32,000-token context length.

**`voyage-multimodal-3.5`: supports 2048, defaults to 1024.** It vectorizes interleaved text, images and videos, and 256 and 512 are available too.

**`voyage-multimodal-3`: cannot match.** The older multimodal model outputs 1024 dimensions only. It handles interleaved text and content-rich images such as screenshots of PDFs, slides, tables and figures. Both multimodal models have 32,000-token contexts and use `multimodal_embed()` in place of `embed()`.

**Finding.** Every shortlisted model supports 1024, while two of them lack 2048.